**Review notes: a plan to expose an internal MCP server through a Claude Enterprise MCP tunnel**

The plan under review adds a private Model Context Protocol (MCP) server to claude.ai as a custom connector, using an MCP tunnel in Claude Enterprise. It makes four assumptions, quoted here with comments.

*"The server needs no login, because the tunnel belongs to us."* A tunnel does serve only the organization that created it, but it performs no authentication of callers. Require OAuth on this server and on every other MCP server behind the tunnel. A private authorization server is no obstacle, since OAuth sign-in can be set up through the tunnel too.

*"Traffic is encrypted all the way, and the route uses an `http://` URL."* These two statements conflict. TLS protects each request from Anthropic as far as the proxy, the `mcp-proxy` container. With an `http://` route, the hop from the proxy to the MCP server is not encrypted. A route can also point to an HTTPS URL.

*"Our long-running import tool always runs to completion."* Calls through a tunnel can be interrupted. Rework the tool so that running it a second time is safe, and consult the limits for MCP servers, which cover interrupted calls.

*"Tokens stop working when the engineer who deployed them leaves."* They remain valid. On a departure, replace any connect token (used by the tunnel client to connect to Anthropic) that the person handled. For a setup token, which adds a certificate authority (CA) to the tunnel, have an Owner revoke it and then check the tunnel's CAs.